**Design note: a request builder for a multi-turn Go chat client on the Claude API**

*Goal.* One function builds `anthropic.MessageNewParams` for each turn with the Anthropic Go SDK, turns on prompt caching, and makes cache behavior observable.

*Marker placement.* The cache marker is the `CacheControl` value. It could be set on a chosen block, such as the final entry of `System`. This design uses the alternative: the `CacheControl` field at the top level of `MessageNewParams`, which lands on the last cacheable block automatically. The builder then needs no logic for finding that block.

*Diagnostics.* Cache diagnostics are requested through the `Diagnostics` field, which is to be sent with every turn. Its `PreviousMessageID` holds the ID of the prior response, wrapped by `anthropic.String`. The first turn has no prior response, and leaving the struct empty would send nothing at all, so the builder starts from an explicit null.

```go
// param is github.com/anthropics/anthropic-sdk-go/v2/packages/param
diag := anthropic.DiagnosticsParam{PreviousMessageID: param.Null[string]()}
if previousID != "" {
    diag = anthropic.DiagnosticsParam{PreviousMessageID: anthropic.String(previousID)}
}

params := anthropic.MessageNewParams{
    Model:        "claude-opus-5-6",
    MaxTokens:    16000,
    CacheControl: anthropic.NewCacheControlEphemeralParam(),
    Diagnostics:  diag,
    Messages:     history,
}
```

*Caller's duties.* After each response, the caller saves `resp.ID` as the next `previousID`. It also records `resp.Usage.CacheReadInputTokens` and `resp.Usage.CacheCreationInputTokens`, the two usage fields that show whether the cache is being hit.